**New to this. We run Claude Managed Agents on our own server, and a teammate mentioned "risk detection." What does it do, and where do I enable it?**

Risk detection is a feature of self-hosted Claude Managed Agents that runs checks over the recent sessions of your agents and reports the risks it finds. You decide which agents it reviews, so you can leave some of them out.

You enable it in the console on your own server, under **Risk detection**. That same page displays the results once a check ends, with one row for each risk and agent. From a row you can open a session and read the finding, the evidence, and a recommended fix.